**`np.argmax` as the last step of a Voyage AI semantic search**

`np.argmax` returns the position of the highest similarity score, which identifies the nearest neighbor: the document closest to the query in embedding space. In this Python example, the query is wrapped in a list for `embed()`, and `[0]` takes out its vector.

```python
import numpy as np
import voyageai

vo = voyageai.Client()
documents = ["Owls hunt at night.", "Cement hardens after mixing with water."]
query = "Which birds are nocturnal?"

doc_embds = vo.embed(documents, model="voyage-4", input_type="document").embeddings
query_embd = vo.embed([query], model="voyage-4", input_type="query").embeddings[0]

similarities = np.dot(doc_embds, query_embd)
print(documents[np.argmax(similarities)])
```